`excludeRollups: true` belongs on every discovery and count query, according to the tres-rollup-rules skill in the TRES Finance plugin for Claude Code. The filter drops ROLLUP and ROLLUP_FEE sub-transactions, so counts reflect what a new rollup rule (one that consolidates repetitive sub-transactions) would actually capture. This matches the rollup engine's own selection. Leaving it off would double-count groups that a prior rule has already rolled up. The skill warns that `onlyRollup: false` is no substitute, because it is a no-op.